`oauth.appendOfflineAccess`, when On (`true`) in a Claude Desktop on 3P `managedMcpServers` entry, requests the `offline_access` scope for a refresh token even if the identity provider does not list it in `scopes_supported`. With `authorizationUrl` and `tokenUrl`, the app reads no such list, so On is used if the provider accepts that scope. Set `scope` as well: if neither `scope` nor the MCP server names a scope, the app adds nothing. For Google, leave the setting unset.

```json
"oauth": {
  "clientId": "<client-id>",
  "authorizationUrl": "<authorization-url>",
  "tokenUrl": "<token-url>",
  "scope": "<scope>",
  "appendOfflineAccess": true
}
```